**Native installs and release channels that move back**

Native installs of Claude Code got a new rule in version 2.1.353 (December 18, 2026), taking effect from January 6, 2027. When a release channel moves back to a release before 2.1.353, a native install stays on its version. The older release can still be installed explicitly:

```
claude install <version>
```